**Q: I thought Auto mode in Claude Code was only the default on certain paid plans. Has that changed, and what does Auto actually do?**

It depends on your version. From Claude Code v2.1.283 onward, Auto is the built-in starting permission mode for interactive terminal sessions and VS Code sessions. On versions before v2.1.283, it is the built-in starting mode only on the Pro, Max, Ultra and Team plans, which matches what you remember.

A permission mode sets what Claude can do without asking you. In Auto, a classifier reviews most actions in the background. Rather than prompting you for approval, it blocks the actions it considers risky. Note the word "most": the review doesn't cover every action.